**Q: I'm new to the TRES Finance plugin for Claude Code. When Claude collects my wallet data, what time period does it use, and can I pick my own?**

By default, Tres Finance chooses. The plugin's tres-data-collection-commit skill tells Claude to leave `fromDate`, `toDate` and `commitId` out of `triggerCommit`, the mutation that starts a data collection run (a commit), so that Tres picks the defaults. The exceptions are when you specifically ask for a date range or for a retry of a specific commit.

If you do ask for a range, the skill has Claude pass `fromDate` and `toDate` as ISO 8601 UTC values. It also tells Claude to confirm that range in the summary shown to you before the mutation runs.